The `geometry_path` value `none`, in the claude-for-manufacturing geometry estimate contract, means the package contains no geometry, as with a repeat part named by number only. No geometry estimate is produced for such a line. It is instead priced from its routing or actuals after Gate 3 in the RFQ-to-quote chain, or a question goes back to the customer.